An error message in Claude Code that refers to a `workspaceId` constructor option can mislead users of Claude Models on Google Cloud (Anthropic managed), the Anthropic-run Claude API reached via a Google Cloud project. That option serves developers calling Anthropic's SDK from their own code, so a Claude Code user should disregard it. What Claude Code needs is the workspace ID, a value beginning with `wrkspc_`, in the environment variable `ANTHROPIC_GOOGLE_CLOUD_WORKSPACE_ID`. Setting that variable and then restarting Claude Code is the fix for `No workspace ID found`.